Marguerite teaches high school chemistry and keeps one Claude project for lesson plans and another for lab schedules. She would like the first to consult the second, but she doesn't want her projects to start contacting each other without her say.

Messaging between projects, a beta feature that Anthropic announced in the Claude changelog on December 22, 2026, puts that decision to her directly. The first time a project messages another project, Claude asks the user for permission. The request offers two options, "Allow once" and "Always allow." When her lesson plans project first goes to message the lab schedules project, Marguerite sees this request and picks between a one-time approval and a standing one. The feature is offered on Pro, Max, and Ultra plans in the Claude apps, and Anthropic notes that it may change during the beta.